Anyone who wants to see a sample output report for the chief of staff agent in Anthropic's Claude Agent SDK recipes can read a budget analysis written for an invented startup called TechStart Inc. The report weighs a decision to hire three senior backend engineers, and none of its numbers describe a real business. Headed "Budget Impact Analysis: Hiring 3 Senior Engineers", it is stored in the anthropics/claude-cookbooks repository on GitHub at the path `claude_agent_sdk/chief_of_staff_agent/output_reports/hiring_decision.md`.